**I'm new to this. I uploaded my project into a Claude Code cloud session on our Team plan and want my lead to review what Claude did, but sharing fails. What am I missing?**

The upload is what blocks you. On Enterprise and Team plans, a Claude Code cloud session that uses uploaded code can't be shared, since there's no way to check who is allowed to see that code. Trying again won't change the result.

To let your lead read work on that project, begin a new session whose repository is on github.com and wasn't uploaded, then share the new session. If the repository is private, your lead needs access to it through their connected GitHub account to open the link.